Last week a dental office receptionist answered a question from Claude Desktop's built-in browser about letting a site reach the office printer. Today she can't recall what she picked, and she wants to find where that decision went.

Her answer stays in a setting called "Local network access", which sits in the browser's menu. The setting is per site, so the choice she made belongs to that one site. Claude Desktop's built-in browser asks the question the first time an HTTPS site tries to reach a device on the network, such as the printer, or an app on the computer. To find her earlier decision, she looks in the browser's menu for the Local network access setting for that site.